**A 404 after reporting a tool call as still running**

An agent on a message thread (beta header `message-threads-2026-08-12`, Claude Messages API) may get a 404 on a continue request when it submits a `tool_result` block marked `status: "running"`. Sending a follow-up block for that same call can have the same outcome. The 404 is possible, not guaranteed. It reflects a gap in what threads handle: in certain cases they don't support async tools.